An insurance adjuster, Odile, attaches an 8MB file in claude.ai without trouble. A colleague on the engineering team tries to send the same file through the Claude API for an automated workflow and cannot work out why size should matter in one place and not the other.

The two routes had different ceilings. In the evaluation of the Claude Cookbook guide on retrieval augmented generation, published July 2, 2024 and based on the Claude documentation of that time, the reference answer listed upload file size limits of 5MB for the API and 10MB for claude.ai.

Under those figures, an 8MB file fit within the claude.ai limit and exceeded the API limit. The engineer would have needed to bring the file to 5MB or less before uploading it through the API. Both numbers describe the documentation behind that 2024 evaluation.